**The stored domain of an MCP tunnel with a setup-issued certificate**

The stored domain is the tunnel domain that the setup component of a Claude Enterprise MCP tunnel saves at its first run. If setup also issues your server certificate, deploying a corrected value means removing the stored domain and running setup again, and this holds even when the ID is the only wrong value. The run needs no valid setup token unless you got one for the correct tunnel. Should setup fail, correct the setup error, then repeat the command or the sync.